**Q: We snapshot-test our Claude API requests. For `computer_toolset_20260801`, which keys belong in the entry, and could Anthropic slip a new action into it later and surprise our handler?**

The entry needs `type`, and it can also carry three optional fields: `configs`, `cache_control` and `allowed_callers`. The only value `allowed_callers` takes here is `["direct"]`. Don't include `name`: computer use and browser use are client toolsets (one entry that declares several Anthropic-defined member tools your app runs), and the dated `type` string already determines what the members are called.

That same dated `type` answers your second worry. Additional members come only with a new dated `type`, so a request pinned to `computer_toolset_20260801` or `browser_toolset_20260801` won't gain members until you change the string yourself.